Cox Communications' leadership named three priorities for adopting AI: revenue growth, customer experience and cost. Growth ranked first and was the hardest to deliver, according to the June 29, 2026 Claude case study. Sarah Kim, Head of Marketing for Cox Business, said, "The one-to-many marketing approach was no longer delivering the growth we needed." In her account, Cox had to move to a more targeted, personalized approach, and AI became essential to operationalize and scale that go-to-market model across marketing and sales.